Lars, a DevOps lead at an energy company, pasted his whole `sandbox` block from `managed-settings.json` into the central JSON and expected developers' terminals to be confined to a short list of hosts. The sandbox never turned on.

In the Enterprise Admin Console, the sandbox settings in the JSON on the **Claude Code** page can't turn the Claude Code sandbox on. The sandbox and the hosts it allows are set with **Allowed egress hosts** on the **Capabilities** page. Lars lists his hosts in that field and makes sure that it has no `*` entry.

Restrictions such as `sandbox.filesystem.denyRead` still go in the JSON. Because fields on the **Desktop 3P** pages also apply to Claude Desktop, he checks that the values work there too. The settings reach a developer only while that developer is signed in to the organization from Claude Code.